**Confirming outcomes step by step**

Taking an action does not tell Claude whether the intended result occurred, because Claude operates blindly unless it can observe the environment. A developer designing a Claude agent should therefore pair what the agent does with a check that confirms the outcome. No particular method is required; some kind of verification or inspection is what counts. Applied to every action the agent takes, this pairing is the working rule of environment inspection.